A test-prep company defined a target result for its Claude Managed Agents (beta) session, sending `user.define_outcome`, and added an alert that fires if no evaluation has begun within a few minutes. The alert rings on every large job, while the agent is still generating practice questions.

On large jobs the agent uses dynamic workflows and starts a workflow run, which handles work with many pieces. With an outcome defined, no evaluation starts while a run is running, so the silence is expected. After the run's `workflow_run.status_ended`, the server sends the agent an ending notice, and the agent's turn on that notice can start an evaluation.

The alert should therefore stay off while a run is running. A later start is possible but not certain at that point: the agent can also begin another run during the same turn, which again keeps evaluation from starting.